**Decision guide: does the legal plugin already include a server for your tool?**

The Legal Productivity Plugin in Anthropic's knowledge-work-plugins GitHub repository supports in-house legal teams, and it connects to tools through MCP servers. One rule from its CONNECTORS.md file shapes every choice below. Plugins are tool-agnostic, so workflows refer to categories rather than products. The `.mcp.json` file pre-configures certain MCP servers, yet any MCP server belonging to the category will work. Categories appear in plugin files as placeholders such as `~~CRM`.

**If your team signs documents electronically:** the category is `~~e-signature`. DocuSign is the included MCP server. Teams on Adobe Sign will find it listed as another option.

**If your team tracks work in a project tool:** the category is `~~project tracker`. Atlassian (Jira/Confluence) is included. Linear and Asana are the other options named.

**If your team uses a CLM tool:** the category is `~~CLM`, and no server is included. Ironclad and Agiloft are listed as options, so a team that wants this category has to connect an MCP server itself.

**If your team uses a CRM tool:** the category is `~~CRM`, which likewise has no included server. Salesforce and HubSpot are the listed options.

**If your tool is not named at all:** check whether it has an MCP server and which category it falls under. The named products are not the only ones allowed, because any MCP server in the category works.